A union negotiator has practiced for a panel debate with friends, and she wins every time. The trouble is that her friends agree with her and offer objections that fall over at the first push.

When she asks Claude to build a debate practice artifact, an interactive tool for rehearsing against an opponent, she can set the level of opposition in the prompt itself. She asks for the strongest possible opponent and says outright that she doesn't want strawman arguments, meaning weak versions of the other side that are easy to knock down. Wording like this works:

"Can you create an artifact where I can practice debating any topic against the strongest possible opponent? Make it genuinely tough - I need practice against the best case for the other side, not weak strawman arguments."